**Q: I came across something called Pyvar Arch Storage in the Claude marketplace. What part of pyvar does it deal with?**

It deals with pyvar's storage architecture. Pyvar Arch Storage is a plugin listed in the Claude marketplace, and its one-line summary reads "Arch: Redis cache, PostgreSQL/SQLAlchemy, S3/MinIO Parquet object store". That summary names three storage pieces. The first is a cache built on Redis. The second is PostgreSQL, used together with SQLAlchemy. The third is an object store on S3 or MinIO for Parquet data. The listing page has an "Add to Claude" button, and the plugin's contents are aimed at people who contribute to the pyvar codebase.